**Q: Am I right that a Claude Code skill won't load if its frontmatter gets too big?**

Correct. Frontmatter is the block at the top of the file, and since Claude Code 2.1.340 it has a limit. Skills, commands and agents that come from a project or a plugin don't load if that frontmatter is over 64 KB. The limit is stated for the frontmatter, not for the file as a whole. To find out which file went over, run `/status`, which names the file.